The TLS session in a Claude Enterprise MCP tunnel, which encrypts traffic from Anthropic to your proxy, holds up against a content delivery network (CDN) that only forwards or logs what passes through. It doesn't hold up against a compromised CDN. Such a CDN can capture both the connect token and the setup token in transit, or steal an Owner's claude.ai session. From there it can add its own certificate authority (CA) to the tunnel and receive your requests.